To get from a Slack channel to that channel's Claude Tag page on claude.ai, you have two routes. One is to ask for the link by posting this in the channel, and Claude answers with it:

```
@Claude !configure
```

The other is to look at the bottom of any reply Claude has posted in the channel, where the footer contains a link to the identical page. That footer link is labeled **Configure**. It appears only on channel replies and is absent from replies in DMs.